**How does the earnings-analysis workflow wrap up, and how long are the last stages supposed to take?**

The workflow reference for the earnings-analysis skill, which ships in the earnings-reviewer agent plugin in Anthropic's anthropics/financial-services GitHub repository, closes with two phases. Phase 4, Report Creation, is budgeted at 2-3 hours and contains Step 13 (creating the DOCX report) and Step 14 (optionally updating an XLS model). Phase 5, Quality Check & Delivery, gets 30 minutes and contains Step 15 (the quality checklist) and Step 16 (delivering the report). By that point, the earlier phases have covered data collection, analysis and chart generation, so these two phases turn that work into a checked, finished document.